**So we've got Claude Code working in GitLab pipelines, great! Now how do we get it to behave the way our team wants? Is there some settings screen?**

Claude Code for GitLab CI/CD (beta) is guided in two primary ways, and both are text that you write. The first is a `CLAUDE.md` file, where you define coding standards, security requirements and project conventions that Claude reads during runs and follows. The second is a custom prompt passed with `-p` in the job, such as `claude -p "Review this MR"`, which carries instructions for one specific task. A practical split is to keep project-wide rules in `CLAUDE.md` and give each job its own task through `-p`.